**Q: I assumed that sending the beta header was how you opt in to organization webhooks on the Claude API. I'm sending `anthropic-beta: webhooks-2026-10-07` and the update call still returns 404. Why?**

The header is required, but it doesn't grant access by itself. Anthropic switches organization webhook endpoints on separately for each organization. Until it has done so for yours, a call to `POST /v1/organizations/webhooks/{webhook_endpoint_id}` returns `404`, even when the header is present.

That gives you two causes to check when this endpoint returns `404`: a missing beta header, or an organization that hasn't been turned on yet. You've ruled out the first. Note also that organization webhook endpoints are a beta feature and are not available to organizations that have HIPAA readiness enabled.